The developer of a pharmacy refill chatbot has been clicking through Claude Console menus, looking for the place to accept the agreement for handling patient data.

Self-serve HIPAA readiness, using Anthropic's standard Business Associate Agreement, starts on the Console's Data privacy page:

1. Go to `platform.claude.com/data-controls/privacy`. If the address opens a different page, the card is on that page.
2. Look for the **HIPAA compliance** card, which organization admins with the HIPAA management permission can see.
3. If the page has a dropdown menu at the top and the card isn't showing, select **Organization** from it.

A developer in an eligible organization who can't open the page or find the option should ask an organization admin to complete the steps. This self-serve path isn't available to organizations with a zero data retention arrangement.